Kwame, a database administrator at an online retailer, got a ticket that says only "the Claude Code gateway needs somewhere to remember who is signed in." He needs to know which database engine to provision and whether it has to be reachable from the internet.

Claude apps gateway has a store, which holds session state. In the AWS example deployment, that store is an Amazon RDS for PostgreSQL instance. Kwame should place the instance in private subnets, alongside the gateway, and leave it not publicly accessible. The gateway learns where the database is from the Postgres URL, which the example keeps in AWS Secrets Manager.

This setup comes from a working example for customer-managed infrastructure, so he should adapt it to his company's environment rather than treat it as a supported production deployment.